A public library's kiosk answers "is this book on the shelf?" by asking Claude Haiku 5.5 for a JSON object that the screen displays. The developer supplied a catalog lookup tool and turned reasoning off. The logs show some answers arriving as JSON with no lookup made beforehand.

This matches a known behavior on the Claude API: with thinking off, Claude Haiku 5.5 can skip a tool call that it needs when the output is JSON. Requests that combine JSON output with the developer's own tools should use adaptive thinking.

For the kiosk, the change is in the `thinking` field of the lookup requests. Instead of `{"type": "disabled"}`, they send:

```json
"thinking": {"type": "adaptive"}
```

Omitting `thinking` from the request enables adaptive thinking as well.